**`allowed_domains` for Bash, PowerShell and Monitor in Claude Code**

`allowed_domains` is a per-command option that Claude Code 2.1.271 (September 14, 2026) added to three tools: Bash, PowerShell and Monitor. It applied in auto mode with sandboxing. The hosts that a command needed were reviewed together with the command itself, and access to those hosts was opened for that one command only. Hosts outside that set were refused.